An architecture firm's drafting agent leaves working files on disk, and staff have a habit of asking an engineer to dig old drawings out of storage after the related session has been deleted. The deployment is on release 0.16.0, and an upgrade is scheduled for next week.

That habit is at risk. Upgrading self-hosted Claude Managed Agents from 0.16.0 or earlier on Kubernetes can permanently delete the `/workspace` volumes of two kinds of sessions: those that were deleted, and those that were lost in a restore.

To keep the files, the engineer copies them before upgrading, while the old release is still running. The affected sessions appear in the log of the dispatcher, the component that manages an environment's sandboxes. Once the sessions are identified, the engineer copies the needed files from their volumes with the firm's own Kubernetes tools.